**Q: My review from Claude for Financial Advisors says "— pending assigned benchmark" even though our platform returns benchmark numbers. Why?**

The portfolio-rebalance-review skill in Anthropic's plugin warns that a portfolio platform's benchmark fields can return a plausible return for an asset-class index rather than the household's assigned benchmark, which it calls "a real figure answering a different question." It tells Claude to present a benchmark return as the household's only when the data's origin ties it to that household or account. A performance report that states the household's benchmark does so. A bare benchmark field returned for a position or an index does not. Without that tie, Claude is to name what the return is measured against, or mark the comparison "— pending assigned benchmark".